# Turning on conversation text for a new Claude trace setup

Prompts and responses stay out of Claude API OpenTelemetry spans until someone opts in. The opt-in happens during setup: when you add a destination for the API's spans, or when you configure an Anthropic SDK client. Each destination and each client holds its own choice. Leaving it alone gives you the default, which omits model prompts and responses, and changing it includes them. This setting is called the content mode. Its default value is Metadata only (`metadata_only` in the SDK), and the alternative is Full content (`content` in the SDK).